A museum's cataloguing assistant has Claude describe artefacts in a set format. Its retry wrapper re-sends any turn that goes wrong, and the developer notices it also re-sends turns whose ending says the format was never met.

That ending is the stop reason `schema_enforcement_failed`, which means the output never matched the schema. A streaming loop over the TypeScript SDK's tool runner (`client.beta.messages.toolRunner` with `stream: true`) should stop on it and not retry. The check casts the field to `string` and throws an error that the catch block rethrows:

```typescript
class TruncatedToolInput extends Error {}

// inside the outer loop over the runner
const message = await messageStream.finalMessage();
if ((message.stop_reason as string) === "schema_enforcement_failed") {
  throw new TruncatedToolInput("output never matched the schema");
}

// inside the catch block
if (err instanceof TruncatedToolInput) throw err;
```

Retries are for unparseable tool-input JSON and dropped connections. On `@anthropic-ai/sdk` releases before 0.121.0, the runner executes that turn's tools unless the loop stops first.